**A GitHub repository is missing when connecting a marketplace**

Having personal access to a repository isn't enough to sync it as a plugin marketplace for a Claude Team or Enterprise organization. Claude looks at the personal GitHub token only as an initial access check, and the actual sync relies on an app installation token. When the repository can't be seen during the connection step, make sure that it has the Claude GitHub App installed.